**`label_id` and `entra_tenant_id` in Inference hooks**

`label_id` and `entra_tenant_id` are the identifying fields of a label whose `type` is `"mip"`, meaning Microsoft Purview Information Protection. Such labels are listed in `sensitivity_labels.labels` of a file frame, the upload request from Inference hooks (Claude Enterprise only; file checks are beta). `label_id` is the label's GUID, written in lowercase with no braces. `entra_tenant_id` gives, in the same form, the GUID of the tenant that the label names. It is `null` if the label doesn't name exactly one tenant as a GUID.

```json
{
  "type": "mip",
  "label_id": "33333333-3333-3333-3333-333333333333",
  "entra_tenant_id": "44444444-4444-4444-4444-444444444444"
}
```